The Clio plugin, which connects Claude to Clio's legal AI agent Vincent, offers citation checking among its features. The user supplies a document, and the authorities cited in that document are verified. As with the plugin's other capabilities, Clio Work is required, and the features and jurisdictions available depend on the user's plan.